Months ago, a developer at a photo-album printing service exported a personal API key in a shell profile and forgot about it. Today the same developer edits `.env` so that a caption-writing agent reaches its model through the company relay, and the old key still wins.

On Docker Compose, values in the shell override the ones in `.env`. For a self-hosted Claude Managed Agents server that reaches a model gateway under the default provider, `ANTHROPIC_BASE_URL` and the credential (`ANTHROPIC_API_KEY` or `ANTHROPIC_AUTH_TOKEN`) belong in `.env`, not in the shell. Every `docker compose` command then needs a prefix that unsets the shell's copies:

```bash
env -u ANTHROPIC_BASE_URL -u ANTHROPIC_API_KEY -u ANTHROPIC_AUTH_TOKEN docker compose up -d
```

The example uses `up -d` because a restart doesn't reread a changed `.env`.